An engineering manager named Dev has Anthropic's HR plugin installed and wonders whether he must memorize a command before asking Claude about his open backend role. For hiring questions he does not need one. The plugin, from the anthropics/knowledge-work-plugins repository, includes a skill called `recruiting-pipeline`, and skills there are knowledge that Claude applies automatically when relevant, unlike the slash commands a user invokes explicitly. The skill's description lists its trigger phrases: "recruiting update", "candidate pipeline", "how many candidates" and "hiring status". It also applies when the user discusses sourcing, screening, interviewing or extending offers. Dev can type "how many candidates are at the interview step?" or simply begin discussing how to screen applicants, and either message matches the conditions under which the skill is meant to be used.